**`docs.example.com` as a list entry: what it leaves out**

`docs.example.com` in a Claude Managed Agents `allowed_domains` or `blocked_domains` list (beta header `managed-agents-2026-04-01`) matches itself and its own subdomains. It does not match the parent `example.com`, and it does not match the sibling `api.example.com`. The `www.` prefix behaves like any other subdomain label, so `www.example.com` leaves `example.com` uncovered, and the two count as different domains within a list. The bare `example.com` covers both. When `web_search` and `web_fetch` lists are compared with hostnames, letter case makes no difference.